**Q: Do I have to write the OAuth redirect and token-refresh code myself when my Claude Code plugin connects to a remote MCP server?**

No. According to the authentication reference in the plugin-dev toolkit's mcp-integration skill, Claude Code automatically runs the complete OAuth 2.0 flow for SSE and HTTP MCP (Model Context Protocol) servers. The sequence starts when a user tries to use one of the server's tools. Claude Code detects that authentication is needed and opens a browser for OAuth consent. Once the user authorizes in the browser, Claude Code stores the tokens securely and refreshes them automatically from then on.